Amara maintains a trip-planning agent on Claude Managed Agents and wants it to get a second opinion from a stronger model mid-turn. Her first attempt was to write a tool schema called "ask_expert". Her second idea was to create another agent just to answer questions.

Neither is needed. The feature is the advisor, a more capable model that the working model consults during a turn, and it is declared in the roster. The roster is the `multiagent.agents` list, where the advisor entry sits alongside any specialist agents. It is not a tool definition, and it is not an agent created separately. With the Python SDK (`anthropic>=0.121.0`) and the `managed-agents-2026-04-01` beta header, Amara passes this argument to `client.beta.agents.create`:

```python
multiagent={
    "type": "coordinator",
    "agents": [
        {"type": "advisor", "model": "claude-opus-5-5"},
    ],
}
```

At runtime the platform itself turns that entry into an `advisor` tool for the working model.